**Q: Let me check my reading of the `search-discovery` skill in `anthropics/commerce-agents`: if the customer gives no budget, the shopping agent should still search rather than stop and ask. Right?**

That's correct. The skill, part of Anthropic's shopping agent, makes searching the default. A budget, a size, or a recipient the agent was not given is treated as something that narrows the shortlist, so the agent runs the search and asks about the missing detail in its reply text.

There is one exception. The agent asks first only when the search cannot be run without the missing fact, and the skill's example is a stay with no dates. Even then the instruction is to ask that one question.